A contract may contain no clause on a topic at all, or it may contain language that resists classification because the drafting is ambiguous, the clause is partial or provisions conflict. Anthropic's corporate-legal plugin (claude-for-legal repository) labels these cases differently in its tabular-review skill. Language that exists but can't be confidently classified is marked `unclear`. A clause found missing after the document has been read, with confidence that the subject isn't addressed, is marked `not_present`.